**We're on Claude Enterprise and a colleague wants to try Claude Dashboards and Claude Motion. I take it an admin has to switch them on first?**

That's correct. On Enterprise plans, Claude Dashboards and Claude Motion are both off by default, and admins turn them on in Organization settings > Artifacts. Anthropic stated this in its October 8, 2026 announcement of the two betas. Dashboards builds a dashboard from a plain-language question and keeps it current as the data changes, while Motion animates text, charts, shapes, and images by writing code.